# Questions about auditing and removing a channel's access in Claude Tag

**Where can I see everything Claude can use in a Slack channel?**
At `claude.ai/admin-settings/claude-tag`, open the channel's page from the **Channels** tab and read the **Claude's access** table. It shows each connector, plugin, skill, and repository that reaches the channel. Bundles from the **Bundles** tab appear as rows with their items listed beneath.

**Why does the table show items nobody added to this channel?**
They are inherited. Claude Tag has three scopes (the channel, its workspace, and **Slack**, which spans all connected workspaces and channels), and a channel gets the union of the bundles at all three. Adding something to the channel doesn't replace what comes from above, and every repository and plugin from any bundle in that chain is included. The **Inheritance** column gives the origin of each bundle and of each item outside a bundle.

**How do I remove a plugin, skill, or domain?**
When its row reads **Added here**, use the row's menu.

**Why is there no menu on a connector or repository row?**
Those items are managed elsewhere. For a connector, select the row to open the connector's page and change where it applies under **Assign access**. For a repository, GitHub access configuration governs where it applies.

**After removing a plugin, where do I pick a replacement?**
Select **Add** under **Claude's access** and use the dialog's **Plugins** or **Skills** tab, which lists what is already on the **Skills and plugins** tab. If the item isn't there, an Owner can search the rest of the organization's library from that dialog on a workspace's or channel's page.